The Workload Authorization Grant draft specification, listed on the IETF datatracker as `draft-carleton-workload-authz-grant`, is the basis for workload authorization grants (WAG) in Claude Managed Agents. WAG belongs to agent identity. With it, an agent accesses an MCP server under an identity of its own, not the developer's, and the developer has no token or secret to create, store or rotate. On the Claude API the feature is in beta and is available by request.